`Upload::from_path()` is the first of three steps for sending a file on disk, such as a PDF, to Claude with the Anthropic Rust SDK (beta):

```rust
let upload = Upload::from_path("report.pdf")
    .await?
    .content_type("application/pdf");
let file = client.files().upload(upload).await?;
let document = DocumentBlockParam::from_file_id(&file.id);
```

The second step uploads the file, and the third turns its ID into a document block for use in a message. When the content is already in memory, swap the first step for `Upload::from_bytes("Crabs walk sideways.", "notes.txt").content_type("text/plain")`.